`EnvironmentWorker` is the SDK worker for self-hosted sandboxes in Claude Managed Agents (beta). Only the Python, TypeScript and Go SDKs include it. Its `tools` factory, named `ToolsFunc` in Go, is where you pass custom tools (tools your own code runs) together with the built-in toolset. In Python the argument looks like this, where `get_order_status` is your custom tool:

```python
tools=lambda env: [*beta_agent_toolset_20260401(env), get_order_status]
```